A retiree reviewing his savings starts his message with a long paragraph casting the AI as a flawless, famous authority on money, hoping for sharper answers. This is role prompting: defining an expert persona or perspective in the query, as in "You are a financial advisor."

Anthropic's "Best practices for prompt engineering for 2026" (November 10, 2025) says the technique can be effective, but that modern models are sophisticated enough that heavy-handed role prompting is often unnecessary. It also warns against over-constraining the role, because overly specific roles can limit the AI's helpfulness. Its comparison is that "You are a helpful assistant" is often better than "You are a world-renowned expert who only speaks in technical jargon and never makes mistakes." Following that advice, the retiree would cut his paragraph down to a light role or drop it.